**The log is silent about a deleted session: what next?**

Silence in the dispatcher's log doesn't settle whether a deleted self-hosted Claude Managed Agents session left a volume behind. Those log lines appear at 5-minute intervals, so wait that long and search again. Still nothing? Ask Kubernetes for the object that owns the volume. If none comes back, the storage has been freed. If one does, confirm the deletion with that ID before removing anything. The resource is `sandboxes` on GKE and `sandboxclaims` on other clusters, as in this non-GKE form:

```bash
kubectl -n cma get sandboxclaims -l anthropic.com/session-id=<session-id>
```